Tidying the startup file of a dog-walking scheduler, a new contributor wants to gather all imports at the top and move the lone function call between them further down. The app uses the `anthropic` Python SDK 1.x, and that call is position-sensitive:

```python
# the very first lines of the application's entry point
import httpx2

httpx2.alias_httpx()

import httpx  # httpx.Client is httpx2.Client
```

`httpx2.alias_httpx()` makes `httpx` refer to the `httpx2` module, the fork that SDK 1.x uses for HTTP. It only works when nothing has imported `httpx` or `httpcore` yet. If either was loaded earlier, the call raises `RuntimeError`, so shifting it below the other imports can break startup.

Repetition, by contrast, is harmless: a second call does nothing. The lines stay first in the entry point, and they are meant for applications, not for a library's import path.